**If nobody is watching our webhook endpoint, does a human hear about it when our customer-managed key breaks on Claude Platform?**

Usually, yes. When a customer-managed encryption key (CMEK) fails or recovers, Anthropic usually emails the members of your organization who can manage encryption keys, alongside the `external_key.failed` or `external_key.recovered` organization webhook event (beta on the Claude API).

Two limits apply. The email is usual, not guaranteed: when keys at several organizations start failing at about the same time, you might miss it. And although the failure email names workspaces that your key management service (KMS) recently refused, that list might be incomplete. To find everything affected, list your workspaces with `include_default=true` and pick out those whose `external_key_id` matches the key.